The EFS bucket, the Amazon S3 bucket used with Enterprise Frontier Safeguards (beta) on Claude Platform on AWS, needs its cloud account and region chosen before setup begins. Pick from the supported AWS regions. Anthropic recommends `us-east-1`. Check also whether your AWS organization blocks outside accounts with resource control policies (RCPs). If it does, ask early for an exception for Anthropic's AWS account.